Kofi is the only tester at a small scheduling startup. Since the developers began using Claude Code, changes arrive faster than he can try them, and the queue on his desk grows daily.

Stage 4, Test, of Anthropic's AI-native SDLC playbook (August 21, 2026) describes this pattern. Traditionally the signal that code works arrives late: CI minutes later, a tester days later, production weeks later. With an agent producing the code, a late signal means a person has to check all of its output, and that person becomes the bottleneck.

The playbook's advice is to always give Claude a way to verify its own work, whether tests, a build or a screenshot diff. Every session checks its work before a human sees it, iterating until the check passes. The stage also holds that the configuration steering the agent gets regression-tested like the code it writes.